Searching her Anthropic settings JSON for a "name" key, the developer of a wine-pairing recommender finds none and is unsure what to type to select those settings.

The name comes from the file itself. A profile is a named configuration file read by the Claude SDK and the `ant` CLI, stored at `<config_dir>/configs/<profile>.json`. A file saved as `configs/production.json` therefore defines the profile `production`.

There are two ways to select it. The first is an environment variable:

```bash
export ANTHROPIC_PROFILE=production
```

The second is the CLI, which writes the one-line file `<config_dir>/active_config`:

```bash
ant profile activate production
```

The variable is consulted before the file, so it wins when both are present. If `ANTHROPIC_PROFILE` names a profile that is missing, the SDK reports an error instead of trying the next credential source.